On Claude Platform on AWS, a request about one registered encryption key puts the URL-encoded AWS KMS key ARN in the path, as `{id}` in `/v1/organizations/external_keys/{id}`. On that path, IAM authorizes `GET` with `GetKey`, `POST` with `UpdateKey`, and `DELETE` with `DisableKey`. The collection path `/v1/organizations/external_keys` has two more mappings: a `GET` requires `ListKeys`, and a `POST` requires `RegisterKey`. These five actions belong to the `aws-external-anthropic` namespace.